**I've got Claude Code sessions on two machines plus one in the cloud. I thought each was sealed off. Can Claude in one of them send a message to another?**

It can, through cross-session messaging. That Claude Code feature lets Claude message your sessions on other machines, and it also covers your cloud sessions, which run on cloud infrastructure instead of on your own computer.

Don't confuse it with Remote Control, where you are the one sending messages: you use claude.ai/code or the Claude mobile app as a window into a Claude Code session on your machine. With cross-session messaging, Claude is the sender, and your other sessions are the recipients.